Taking notes on a document does not by itself remove the document from an agent's context window. A research agent that read eight files and recorded its findings still ended up hauling hundreds of thousands of tokens of those files through every turn, mostly text it had finished working with. That was the outcome of the baseline run, the session with no context management, in the Claude Cookbook's March 20, 2026 context engineering notebook, which examined it on the 1M-token window of Claude Opus 4.6 and Claude Sonnet 4.6.